"Multiple tool calls" describes a Claude API response in which Claude requests more than one tool at the same time. Each request is a `tool_use` block. The application handles all of them before it continues the conversation, and it sends every result back together in a single `user` message. With async tools the rule still holds, except that a slow call appears in that message as a running result and its outcome follows later.